**`/status` and `/config` in Claude Code 2.1.327**

`/status`, a Claude Code slash command, gained a list of configuration problems in version 2.1.327 (November 17, 2026). The list covered broken agent, skill, command and output style files, keybinding errors, an unavailable sandbox, permission settings that were being ignored, and hook matchers that never match. In the same release, `/config` gained a note that appears on a row when other settings override it.